# A note to a new teammate about runtime after a turn stops

You asked why one of our sessions kept accruing runtime after its turn had already stopped. We use async tools in Claude Managed Agents (beta), so the agent works through scripts that make its tool calls, and most stops don't touch those scripts. They keep working with no time limit, the thread remains `running`, and runtime accrues. The way to end them is to interrupt the agent. The server then ends the scripts and closes their open calls, including calls that wait on us.

Don't expect a message to do that job. On the primary thread, a message leaves scripts open after a refusal, a `billing_error`, the tool use limit, the compaction limit, or another `exhausted` error from a model request. (An `exhausted` error is a `session.error` event whose `retry_status` has the type `exhausted`.) At the budget, the message gets a 400 error. It ends scripts only after another `exhausted` error from outside a model request, only if it arrives before the thread goes idle, and even then a script that waits only on us stays open.

There is also a quieter case. After a stop other than the budget, the server can pause scripts because the agent has a lot of unread output. Unless a call waits on us, the primary thread then stays `running` until we send a message or an interrupt. If we send neither for a few hours, we get a `session.error` event and the thread idles with `retries_exhausted`. The stop from outside a model request is the exception here too: after it, the server ends the paused scripts.